**Two Claude flows compared: what runs for real and what gets stubbed**

An online shop has two Claude-powered flows and builds one eval for each. The starting preference is the same for both: run the real entry point, the function, endpoint or script that produces the output that matters, and measure real outcomes. Stubbing, which replaces a tool with a stand-in, applies only if that run cannot be done safely or reproducibly.

**Flow A: product questions.** The flow reads from a search index. Live external state of this kind needs fixtures or a test instance before an eval can be reproduced, and the team raised it on the first day because the answer drives the remaining design. A test instance exists, so nothing is stubbed and real answers are graded.

**Flow B: order changes.** Its tools write to the orders database and send emails. Real-world side effects like these, or deleting files, are one justification for stubs; the other is a tool that depends on live external state that has since changed. The team cannot run these tools safely, so it stubs them and chooses to replay canned tool results, which is optional. Grading moves to the model's tool calls and response text rather than the downstream effect.

**Inputs.** For both flows the team asked what one request carries besides the text: attached files or images, user metadata or a profile, summarized memory of prior conversations, or a container image or workspace for an agent. Flow A sometimes receives a photo. Flow B receives a user profile and a memory summary. Neither needs a container.